Marta runs a small catering business and has started using an AI assistant, but she has no rule for what to hand over. One week she lets it write everything, and the next she trusts it with nothing. The skill she is missing is Delegation, the first core competency of AI Fluency taught in Claude Academy's AI Fluency Framework Foundations course. Delegation means making thoughtful decisions about what work to do yourself, what to do together with AI, what to let AI handle independently, and how to distribute those tasks. For an upcoming wedding job, Marta can sort the work into those three groups: she might choose the menu herself, draft the client proposal together with the AI, and let it format the shopping list alone. The course lesson "A closer look at Delegation" covers the competency in a 6-minute video.